**Q: If I end the Zoom Cobrowse SDK's CDN URL with `js/2.13.x`, I get patch updates without being moved to 2.14, right?**

Correct. The Zoom Cobrowse SDK version is set with semantic versioning in the CDN URL, and `js/2.13.x` uses the latest patch in the range `>=2.13.0 and <2.14.0`. The alternative is a fixed version: `js/2.13.2` pins exactly 2.13.2.

Both options come from the cobrowse get-started guide in the Zoom plugin for Claude, in Anthropic's knowledge-work-plugins repository. The guide gave 2.13.2 as the current version as of February 2026, and its loader snippet uses the fixed form:

```javascript
`https://us01-zcb.zoom.us/static/resource/sdk/${ZOOM_SDK_KEY}/js/2.13.2`
```

In that URL, `ZOOM_SDK_KEY` is the public SDK Key, and the final path segment selects the version.